Some work that Claude Code requests from a connected tool server takes a long time, for instance exporting a report or running a build. When the server speaks the Model Context Protocol (MCP) and runs such a job itself through the MCP tasks extension, Claude Code calls the job an MCP task. The server is the party doing the work. If your Claude Code version is older than v2.1.304, you don't get these tasks, because that release is the earliest one that supports them.